When no AUTHORITATIVE documents are available and brand guidelines come mostly from conversations, Tribe AI's Brand Voice plugin for Claude Cowork adjusts its confidence scoring. Language Patterns doubles its share of the overall score from 10% to 20%, and Voice Attributes gives up 10% to make room. Medium becomes the rating both for Voice Attributes taken from five or more transcripts, which are not marked Low, and for a Messaging Framework based on consistent patterns in five or more calls. The metadata must state: "Guidelines generated primarily from conversational sources — team review recommended to formalize." The methodology calls these transcript-primary scenarios.